**We have a helper that prepends `anthropic.` to model names for our AWS code paths. Should the `AnthropicAWS` path in Python use it too?**

Skip the helper there. `AnthropicAWS` is the client for Claude Platform on AWS, which takes the bare first-party model IDs, such as `claude-opus-5-6` or `claude-sonnet-5-6`. The `anthropic.` prefix is an Amazon Bedrock convention and must not be added on Claude Platform on AWS, so limit your helper to the Bedrock path.

```python
from anthropic import AnthropicAWS

client = AnthropicAWS()
client.messages.create(
    model="claude-sonnet-5-6",
    max_tokens=1024,
    messages=[{"role": "user", "content": "Name three rivers."}],
)
```

The model string is the same one you would give the first-party `Anthropic()` client.